Comparing a flat results table with the nested file it came from, a data engineer notices that the version details at the top of the file never reached the table. She suspects a bug.

The omission is deliberate. The flattening guide of the instrument-data-to-allotrope skill, in the Bio-Research plugin of Anthropic's knowledge-work-plugins repository, says that flattening ASM (hierarchical JSON) to CSV intentionally leaves out top-level ASM metadata. That includes `$asm.manifest`, which carries the model version and schema URIs, and root-level fields outside the technique aggregate document, such as fields outside `cell-counting-aggregate-document`. The stated reason is to keep the output focused on experimental data.

If schema version tracking is needed for compliance or audit purposes, the guide suggests two routes: store the original ASM JSON alongside the flattened CSV, or modify the flattening script so that it includes these fields.